**"Used and expired" on the Billing page**

"Used and expired" sits under the balance on the Claude for government Billing page. It reports how much credit was used and how much expired unspent since credit was last added to the billing account, the pool that funds the organization. A typical reading is "$20,000.00 used (5%) · $280,000.00 expired". Those two amounts and the balance add up to the total shown beside it. The next time credit is added, both amounts return to zero.